A pair-programming extension lets a person watch and steer while Claude Fable 5.1 edits code. The client already receives progress updates and the prompt has no lines that suppress narration, yet testers want more commentary and a better wrap-up.

For human-in-the-loop work like this, the fix is a short system prompt line. It should state when user-facing text is wanted and what each update should contain. Claude Fable 5.1 writes fewer such updates by default than Claude Fable 5, so the request has to be explicit:

```text
Before you start, say in a line what you're about to do; brief updates while you work help the user follow along. Close with a short recap that stands on its own — what you found, what you did, and what's next — so a reader who only sees the last message has the full picture.
```

This covers three moments: the opening, the work itself and the final message.